Producers at a sports network ask Claude for deep pre-match dossiers. Their tool runs its own stopwatch and drops the connection after 25 minutes, throwing away whatever the request had produced.

The Claude API can enforce a shorter limit itself. Its server timeout, the time it works on one request, defaults to 60 minutes. To lower it, the tool sends the beta header `resumption-2026-10-08` and adds a top-level field to the request body:

```json
"server_timeout_minutes": 20
```

The value must be an integer between 15 and 60, so the field can shorten the timeout but never extend it beyond an hour. With Resumable Messages (beta) enabled, a request that reaches the limit can return a resumption token for continuing the turn. The resuming request may set a different `server_timeout_minutes`, for example 15 as kickoff gets close.